**I'm calling Claude Managed Agents with raw HTTP. Which headers handle auth and versioning? An example I found uses `x-api-key`, but my SDK traffic shows a Bearer token.**

Both forms are valid. Every Claude Managed Agents endpoint needs an `anthropic-version` header, such as `2026-10-21`, plus your API key. The key can travel in either of two places:

```
anthropic-version: 2026-10-21
x-api-key: <key>
```

```
anthropic-version: 2026-10-21
Authorization: Bearer <key>
```

The Bearer token in your traffic is expected, because the SDK releases that send `anthropic-version: 2026-10-21` authenticate with Bearer. Managed Agents is in beta, so a hand-built request also needs the `anthropic-beta` header on top of the version header and the key.